Waiting is part of the procedure when an organization executes Anthropic's standard Business Associate Agreement (BAA) in the Claude Console. After the authorized legal representative accepts, the organization's configuration may not reflect the change right away, and the delay can last as long as an hour. What is being applied during that window is the set of HIPAA readiness controls, which support processing protected health information (PHI) through eligible Claude API features.